**Q: I want my Claude Managed Agents setup defined as code. We have no infrastructure tooling yet. Should I adopt Terraform for this?**

Probably not just for this. In a project that doesn't already use Terraform, the recommended way to manage Claude Managed Agents resources is `ant apply`, a command in the Anthropic CLI (`ant`). Anthropic does publish a Terraform provider, `anthropics/anthropic`, but the recommendation for a project starting without Terraform points to the CLI. Keep in mind too that the provider is in beta, so breaking changes should be expected. Since your project has no Terraform today, start with `ant apply`. If your team already ran Terraform, the provider would be the option to look at.